**Q: New here. I need Claude to hand back recipe data (title, ingredients, steps) in a fixed JSON shape for my app. Is prompting the only lever?**

No. The Claude Messages API has a feature called JSON outputs, which controls the format of Claude's response. On a `messages.create()` call, add:

```
output_config: {format: {...}}
```

The format holds Claude's reply to your JSON schema, so a response that finishes normally is valid and parseable. `output_config.format` is the canonical API-level parameter for it. Every object in the schema needs `additionalProperties: false`. Claude Opus 5.6, Claude Sonnet 5.6 and Claude Haiku 4.5 are among the models that support it. The exception is a CMEK organization, where Claude Fable and Claude Mythos models don't offer JSON outputs and you validate in code.